How complete is the list? A biotech lab's internal tools developer mirrors the add-ons that Claude can use in Slack into a spreadsheet, applying each logged addition and removal, and the sheet has drifted from reality.

Claude Tag (beta API, Claude Enterprise organizations only) reports plugin edits to a Bundle in the Activity Feed event `ccr_agent_proxy_profile_updated`. Its `plugin_ids_added` and `plugin_ids_removed` fields hold at most 100 plugins each.

Check `plugin_ids_incomplete` before trusting them. It's `true` when plugins might be missing, such as when a list was cut at 100, when a removed entry wasn't a valid plugin ID, or when the organization uses or couldn't be checked for a customer-managed encryption key, in which case both lists can be empty. If the field has no value, the event doesn't name the changed plugins. In either situation, refresh the sheet from the Bundle's plugin list.